**Worked example: from one sentence to a color picker MCP App**

Priya has written Model Context Protocol (MCP) servers that expose tools, and she now wants one that shows an interactive color picker. The feature that fits is MCP Apps, which are interactive UI applications built on MCP.

She begins with some reading. An MCP App brings together two MCP primitives, tools and resources, and familiarity with both is recommended. Priya knows tools but has not used resources, so she studies them first. In an MCP App, the server registers the tool and serves the UI as a resource.

Next she picks a starting point. She could set the project up manually, but she wants the quickest route, which is an AI coding agent with the MCP Apps skill, `create-mcp-app`. A skill is a folder of instructions and resources that an agent loads when relevant. With the skill installed in her agent, she types:

```
Create an MCP App that displays a color picker
```

Three things follow. The agent recognizes that `create-mcp-app` applies to the request. It loads the skill's instructions. It then scaffolds a complete project containing server, UI and configuration files.

Her prompt says nothing about how the project should be structured. The skill supplies that kind of material: it includes guidance on architecture, best practices, and working examples, and the agent uses them to generate her project.